Removing a beta header from C# file-handling code starts with a look at the installed package version. A project on an Anthropic C# SDK release earlier than 12.41.0 has to upgrade before it can upload and download without the header. From 12.41.0 onward no header is needed, since the Claude Files API is out of beta. The old string to search for and retire is `files-api-2025-04-14`, and the entry point to use is `client.Files`.